**Can I count on a title for every thinking block?**

*I'm building a timeline view on the Claude API where each reasoning step gets a short heading. With `display` set to `"titles"` in `thinking`, my batch script gets no headings at all, and my live UI gets them for only some steps. Bug?*

Both results are expected. Thinking titles, a beta feature that shows what Claude is working on, are delivered only to streaming requests, so a script that waits for one complete response will not receive them. Switch that script to streaming if it needs the headings.

Streaming doesn't guarantee full coverage either: not every thinking block gets a title. Build the timeline so that a step without a heading still renders properly.